Players of a tabletop campaign generator sometimes get a dungeon description that ends halfway through a room, with nothing to show that text is missing.

Two `stop_reason` values in the Claude Messages API mean truncation. `max_tokens` means the reply hit the request's `max_tokens` limit. `model_context_window_exceeded` means it filled the model's context window; Claude 4.5 and later models can return it, and earlier models need the `model-context-window-exceeded-2025-08-26` beta header. Appending a notice tells the reader the output is incomplete. In Python:

```python
def handle_truncated_response(response):
    text = next((block.text for block in response.content if block.type == "text"), "")
    if response.stop_reason in ["max_tokens", "model_context_window_exceeded"]:
        if response.stop_reason == "max_tokens":
            note = "[Response truncated due to max_tokens limit]"
        else:
            note = "[Response truncated due to context window limit]"
        return f"{text}\n\n{note}"
    return text
```

The other option is to continue generating from the point where the reply stopped. A request that enables Resumable Messages (beta) follows that feature's steps instead.